A freelance developer named Jonas has just switched Claude Code over to Amazon Bedrock for a client's project. He assumed that expired AWS credentials would be renewed on their own, but they weren't.

Nothing is broken: the `awsAuthRefresh` setting is unset by default, and in that state Claude Code doesn't refresh AWS credentials for you. To turn refreshing on, Jonas gives the key a string holding a shell command line that updates his `.aws` directory:

```json
{
  "awsAuthRefresh": "aws sso login --profile myprofile"
}
```

The key works in any settings file: user (`~/.claude/settings.json`), project (`.claude/settings.json`), local (`.claude/settings.local.json`), or the managed settings an organization deploys. Jonas replaces `myprofile` with his own profile name. Claude Code then runs the command when its check of the current credentials against STS fails.